**Is there a job I can wait on so Draining flips back to Ready?**

*I assumed Draining was a background task with an end date. This is an Amazon S3 bucket that we registered as customer-owned storage for Enterprise Frontier Safeguards (EFS, in beta).*

Nothing is counting down. **Draining** means a workspace used the bucket before and none uses it now, and the status stays until you act. Exactly two actions end it: deleting the storage destination, or selecting the bucket for a workspace again.

Claude Platform on AWS removes the first option. There, a storage destination can't be deleted once a workspace has used it, so it keeps showing as **Draining**. Plan to keep the bucket, and Anthropic's access to it.